**Q: As the customer, I'd expect to refuse a clause letting a SaaS vendor train its models on our data. Does the saas-msa-review skill back that up?**

Usually, yes. The skill, part of the commercial-legal plugin in Anthropic's claude-for-legal repository, asks whether the contract explicitly grants the vendor rights to use Customer Data, Customer Content or Usage Data for AI training, model improvement or ML development. On the purchasing side, where you are buying the platform, it says the answer is usually a no: customer data training the vendor's models means the customer is subsidizing the vendor's product and possibly leaking competitive information. For the sales side, where you are the vendor, it describes the grant as revenue if you get it and reputation risk if you abuse it.